Setting up a domain to send email from on Resend can be delegated to an AI agent, which can create the sender domain, verify it, and configure its tracking, TLS and sending/receiving capabilities. The agent can also list, get, update or remove sender domains, and it can create and verify domain claims. The integration behind these actions is the Resend connector from the Claude marketplace.